A history lecturer, Dr. Okafor, has heard that Claude can be connected to the Canvas LMS courses at her university. She has a question about it, and another about her own Claude for Education account, and she does not know whom to ask.

The Canvas connection is the Claude LTI, an LTI 1.3 integration. For questions about a Claude for Education plan account or about the Claude LTI, Anthropic encourages people to contact their university's administrator or administrators. Setup of the integration is also administrator work: its steps are intended for Claude for Education administrators and Learning Management System (LMS) administrators. Dr. Okafor sends both of her questions to the administrators at her own university.